Devon wrote a prompt that has Claude pull dates and party sizes out of restaurant booking messages through the Claude API. He tried it on one polite, well-formed message, saw a correct result, and is about to ship it.

Testing a prompt once and deciding it is good enough carries a significant risk: the prompt may break in production when users provide unexpected inputs. Devon's single message shows only that one tidy case worked, and says little about a diner who changes their mind mid-sentence or books two evenings at once.

Prompt evaluation fits here. It measures how well a prompt works through automated testing. Devon can run his prompt through an evaluation pipeline that scores it, then revise it based on objective metrics. That route takes more work and cost, and it gives him much more confidence before launch.